**Why did adding a Claude Tag credential produce a rule event?**

*Added a credential to a Bundle, got `ccr_agent_proxy_rule_created` in the Activity Feed. Thought rules were domain entries. What's in it?*

A proxy rule in Claude Tag covers two things: a domain entry, or the hosts and paths that receive a Bundle credential. Adding a credential therefore records a rule event, and its fields are the same ones a domain entry's rule event carries: `hosts`, `ports`, `methods`, `hosts_truncated`, `ports_truncated`, `path_pattern_count` and `action`.

The event holds neither the secret nor the text of any path prefix or path pattern. When an organization uses a customer-managed encryption key, or couldn't be checked for one, fields such as `hosts` and `methods` come through empty. The Claude Tag API is in beta and open only to Claude Enterprise organizations.